A nil check can't detect optional data in responses from the Anthropic Go SDK, because the fields aren't pointers. Take a sample `Animal` struct decoded from `{"owners": 1, "name": null}`: `res.Owners` is 1, the null `name` leaves `res.Name` as `""`, and the absent `age` leaves `res.Age` as 0. Those zero values look the same as ones the Claude API could send on purpose. The check that separates them is `res.JSON.<Field>.Valid()`.

```go
if res.JSON.Name.Valid() {
	fmt.Println(res.Name)
}
```